The ThunderPhone connector gives Claude tools for managing AI phone agents on the ThunderPhone voice AI platform, including `create_agent`, `get_agent`, `deploy_agent`, `duplicate_agent`, `delete_agent` and `discard_agent_draft`. Knowledge bases are covered by `create_knowledge_base` and `add_knowledge_document`. For testing, the connector has `create_test_scenario` and `generate_test_scenarios`.